**The Zoom plugin's quick start is an Express app, so I take it there's no serverless example for Zoom Apps?**

There is one. For serverless deployment, the zoom-apps-sdk skill in the Zoom plugin (anthropics/knowledge-work-plugins) points to Zoom's sample repository zoomapps-serverless-vuejs, at https://github.com/zoom/zoomapps-serverless-vuejs, which shows a Firebase pattern. The skill lists that sample as the second step. The first is `examples/quick-start.md`, the minimal Express + SDK Hello World, which it recommends reading so that you understand the base pattern of a Zoom App before moving to the Firebase sample.